Suppose an IT team deploying Claude for Excel, PowerPoint, Word or Outlook on a third-party platform has three remote MCP servers: one where users sign in with OAuth, one that takes a static API key header, and one that is open. The OAuth server needs no `headers` or `discover`, the keyed server carries `headers`, and the open server carries `"discover": false`. All three fit in one `mcp_servers` array, in that order:

```json
[
  { "url": "https://mcp.example.com/mcp", "label": "Research" },
  {
    "url": "https://tools.example.com/mcp",
    "label": "Internal tools",
    "headers": { "X-Api-Key": "sk-tools-xxxxx" }
  },
  { "url": "https://docs.example.com/mcp", "label": "Public docs", "discover": false }
]
```